**`CLAUDE_CODE_LOOP_KEEPALIVE` (Claude Code environment variable)**

`CLAUDE_CODE_LOOP_KEEPALIVE` affects the self-paced form of the `/loop` command in interactive Claude Code sessions. With the value `1`, Claude Code runs one extra iteration when an iteration of the loop ends with nothing scheduled. The condition covers the second iteration and later ones, and the amount added is a single iteration.

```bash
export CLAUDE_CODE_LOOP_KEEPALIVE="1"
claude
```